**Listing the sessions of one agent or one agent version**

To see only the Managed Agents (beta) sessions that were created with a particular agent, give the Claude API's `GET /v1/sessions` that agent's ID in the `agent_id` query parameter. Narrowing further to a single version of the agent takes a second parameter, `agent_version`, whose value is an int32 number. A version number sent alone does not filter the list, because the version filter takes effect only alongside `agent_id`.

```
GET /v1/sessions?agent_id=agent_011CZkYpogX7uDKUyvBTophP&agent_version=1
```